**Current deal endpoints in Zoom Revenue Accelerator?**

There are four, all under `/zra/deals`, according to the Revenue Accelerator API reference in the Zoom plugin of anthropics/knowledge-work-plugins:

```
GET    /zra/deals                       listAllDeals
GET    /zra/deals/{dealId}              getDealDetail
GET    /zra/deals/{dealId}/activities   geAllActivitiesFromDeal
DELETE /zra/deals/{dealId}/activities   DeleteActivityFromDeal
```

The first lists deals, and the second gets the information for one deal. On the `activities` path, GET fetches the deal's activities and DELETE deletes an activity from the deal. Watch the spelling of the third operation ID: it is listed as `geAllActivitiesFromDeal`, starting with "ge" and lacking the "t" of "get". The delete operation's ID begins with a capital letter, unlike the other three.